Once a chat continues as a cloud session, an organization can't count on its AI security server seeing the files added there. The same gap applies to cloud sessions in general, Claude Code, Cowork, the new version of projects, the Files API, Claude Tag and Claude in Chrome. All of these are products or screens other than chats and projects, which file checks, the Inference hooks beta for Claude Enterprise, don't check or don't always check.